**Coming from other SDKs, I expect one shared object that hands out the chat, video and callback services, each with its own delegate property. Does Zoom Contact Center on iOS work that way?**

Yes, that is how the Zoom plugin's Contact Center iOS patterns (in Anthropic's knowledge-work-plugins repository) do it. The shared object is the singleton returned by `ZoomCCInterface.sharedInstance()`. It provides `chatService()`, `videoService()` and `scheduledCallbackService()`, and each service has a delegate property named for its channel: `chatDelegate`, `videoDelegate` and `scheduledCallbackDelegate`.

```swift
let chat = ZoomCCInterface.sharedInstance().chatService()
chat.chatDelegate = self

let video = ZoomCCInterface.sharedInstance().videoService()
video.videoDelegate = self

let scheduled = ZoomCCInterface.sharedInstance().scheduledCallbackService()
scheduled.scheduledCallbackDelegate = self
```